# Test plan for a Claude Tag Bundle plugin client

This plan covers an internal wrapper around Get Bundle Plugins, Update Bundle Plugins and the Plugins API. The Claude Tag API is a beta that only Claude Enterprise organizations can use. A Bundle is the set of instructions and access that Claude Tag attaches to Slack channels or workspaces. Letters stand for plugin IDs, and every added plugin is assumed eligible.

**T1. Pagination.** Look up an ID through the Plugins API. The wrapper must walk all pages, because that list is paginated. Then read the Bundle and expect the full plugin list with no paging. Skip the lookup in an organization with HIPAA readiness enabled, where the Plugins API isn't available.

**T2. Reordering has no effect.** Start with P, Q, R and send R, Q, P. Expect P, Q, R. The wrapper shouldn't report the different order as drift.

**T3. Position of additions.** Start with P, Q and send T, P, S, Q. Expect P, Q, T, S: kept plugins first in their existing order, then new ones in the order sent.

**T4. Edit made in claude.ai.** After a sync, have a person add plugin U in claude.ai. Repeat with read-only mode on, which doesn't stop such edits. On the next sync the wrapper must read the current list, merge U into its own copy and send the result. Without the merge, U is removed.

**T5. Credential side effect.** Connect a credential for one of the services for which claude.ai adds Anthropic's plugin. Expect a new entry in the next read, and expect the wrapper to keep it through the same read, merge and update sequence.